**Q: Should prompts get longer or shorter when moving to current Claude models? I've heard both.**

Both are partly right, because different parts of the prompt move in different directions.

Add text that states exactly what the output should look like, and add explicit requests for features you want, such as animations or interactive elements. Modifiers, meaning words that ask for more quality and detail, can also improve the result.

Cut back text that only previous models needed. Anti-laziness instructions, the kind that told a model to be more thorough or to use tools more aggressively, should be reduced, because Claude 4.6 models are more proactive and might overtrigger on them.